SEP-2596 (created 2026-04-17) supplies the mechanics for a defined deprecation cycle, which the Model Context Protocol (MCP) Core Maintainers agreed was needed at their April 1, 2026 meeting. It responded to two problems. Implementers could not tell whether "deprecated" and "soft-deprecated" meant different things, or how long either state lasted before removal. Proposals open at the time, such as consolidating `Resource` and `ResourceTemplate` (#1540) and deprecating roots, sampling, and logging (SEP-2577), had no process to follow.